Server-side checks for Claude Code's auto mode can be switched off by your own environment. Before February 16, 2027, this happens if you leave `CLAUDE_CODE_AUTO_MODE_SERVER` unset and set `CLAUDE_CODE_DISABLE_EXPERIMENTAL_BETAS=1`, with some exceptions that the documentation on disabling pre-release capabilities covers. The other variable able to disable the checks is `CLAUDE_CODE_AUTO_MODE_SERVER=0`. Setting it is no remedy for the approval prompts or denials you get behind a gateway, which continue regardless.